**Doesn't the Full content setting guarantee that prompts get exported? A colleague insists an organization-level agreement can override it.**

Your colleague has a point. An OpenTelemetry destination set to **Full content** can still receive Claude API spans that contain no prompts or responses. One possible cause is a HIPAA or FERPA data-handling restriction that your organization has with Anthropic.

So when spans arrive with no prompts or responses and the destination already shows **Full content**, find out whether your organization has one of those restrictions before debugging your collector. For HIPAA in particular, API tracing is not eligible, but HIPAA organizations can export metadata.